Some replies from a plant-care app's assistant run too long, and its developer wants to read real exchanges before shortening the system prompt. The workspace uses customer-owned storage under Enterprise Frontier Safeguards (EFS, in beta), so the developer looks to the company bucket. Of the three data categories such a bucket can hold, two contain prompts and responses, and they serve different purposes. A Transcript is the one to open: it is a copy of a prompt and response in readable form, meant for the customer's team. Sealed Safety Data also contains prompts and responses, together with model reasoning, but it is encrypted in Anthropic's format and the team cannot read it, even in its own bucket. The third category, Safety Correspondence, has no prompts or responses.